**`worktree.bgIsolation: "none"` in Claude Code**

Setting `worktree.bgIsolation` to `"none"` lets Claude Code's background jobs edit the working copy directly. It replaces the default, `"worktree"`, under which `Edit` and `Write` are blocked under the session's current directory in the main checkout until the session calls `EnterWorktree`. The `"none"` value is meant for a repository where git worktrees are impractical.

```json
{
  "worktree": {
    "bgIsolation": "none"
  }
}
```